**Q: I've built plenty of REST integrations, so I assumed updating an email thread in the Zoom Mail API is a PUT or PATCH on the thread's URL. True?**

Not for threads. The Zoom Mail API updates a thread with a `POST` to a `/modify` subpath:

```
POST /emails/mailboxes/{email}/threads/{threadId}/modify
```

The operation ID is `update_email_thread`, summarized as "Update the specified thread". The Zoom Mail API reference in the Zoom plugin's rest-api skill (anthropics/knowledge-work-plugins) lists only `GET` and `DELETE` on the bare path `/emails/mailboxes/{email}/threads/{threadId}`. Other Mail resources differ: labels have both `PATCH` and `PUT`, and drafts use `PUT`. Messages follow the same pattern as threads, with `update_email` at `POST /emails/mailboxes/{email}/messages/{messageId}/modify`. Check the Zoom API Hub operation page for the exact scopes before implementing the call.